The `input` field of a streamed `server_tool_use` block (a web search call in the Claude Messages API) is an empty object, `{}`, in the `content_block_start` event. The query follows in `content_block_delta` events whose delta type is `input_json_delta`. Each has a `partial_json` string that may be empty or may end mid-word. Two consecutive pieces from Anthropic's Claude Opus 5.6 example:

```sse
data: {"type":"content_block_delta","index":1,"delta":{"type":"input_json_delta","partial_json":" NY"}}

data: {"type":"content_block_delta","index":1,"delta":{"type":"input_json_delta","partial_json":"C to"}}
```

Joined in order, all the pieces formed `{"query": "weather NYC today"}`.